The launcher script for a museum's audio-guide generator checks `$1` for job details and always finds it empty. Its author expected the queue watcher to hand over the job as a command-line argument.

The script is the `--on-work` target of `ant beta:worker poll`, the CLI command that claims work items for a self-hosted Claude Managed Agents environment (beta, header `managed-agents-2026-04-01`). Details reach the script through two channels. The claimed work item arrives as JSON on standard input, and the poller supplies four environment variables: `ANTHROPIC_SESSION_ID`, `ANTHROPIC_WORK_ID`, `ANTHROPIC_ENVIRONMENT_ID` and `ANTHROPIC_ENVIRONMENT_KEY`.

```bash
#!/bin/bash
work_item_json="$(cat)"
echo "session $ANTHROPIC_SESSION_ID, work item $ANTHROPIC_WORK_ID"
echo "environment $ANTHROPIC_ENVIRONMENT_ID"
```

Start the poller with the script attached:

```bash
ant beta:worker poll --on-work ./launch.sh
```

`ANTHROPIC_WORK_SECRET`, the work item's secret for its session, is not among the variables the poller sets.